A Google Kubernetes Engine cluster that hosts your sandboxes and is no longer on GKE 1.35 rules out some rollback targets for self-hosted Claude Managed Agents, whether you redeploy the old release or restore a database backup. The same targets put sessions at risk in a redeploy: those served by the new release may stop with a failure, may end, and may lose the files in `/workspace`. The releases affected by both warnings are 0.16.x and earlier.